Left uncaught, `ValueError("Unknown tool: ...")` or any other exception raised while running a tool would stop a Python agent loop before Claude learned what went wrong. The fix is to catch the exception and send its message to the Claude API as the tool's result. For an exception caught as `exc` while answering the `tool_use` block `block` (Claude's tool request), the code returns:

```python
{
    "type": "tool_result",
    "tool_use_id": block.id,
    "content": str(exc),
    "is_error": True,
}
```

The tool call sits in a `try` clause, and the `except` clause produces this `is_error` result.